**What's the risk to MCP authentication when a rollback of self-hosted Claude Managed Agents includes a restore?**

The restore can remove a `wag` credential, the vault credential that makes your server fetch a per-agent OAuth access token through workload authorization grants (beta). Losing it doesn't stop the calls: sessions go on to call that credential's MCP server with another credential, or with none. An agent whose `wag` credential named `https://mcp.example.com/tickets`, for example, would then call that server with a different credential or without one. To be able to spot the loss, save the API's record of each active `wag` credential before rolling back, and on a release with grants replace any that are missing or changed.